# A note to a teammate taking over our Claude Platform Terraform repository

You are inheriting a configuration that manages Claude Platform resources with the Anthropic Terraform provider (`anthropics/anthropic`). A few rules cover the files that Terraform produces.

Terraform state is the record of the objects that Terraform manages, and it is stored in `.tfstate` files. Those files never go into version control. State lives in a remote backend, meaning storage outside the working directory. The backend needs these properties:

- It is encrypted.
- It is versioned.
- Its access is logged and controlled.
- It supports locking.
- Only the pipeline that applies the state can read it.

If you ever choose a new backend, three setups are good examples: S3 with a KMS key and least-privilege IAM, GCS with a customer-managed key, and HCP Terraform. The read restriction to the applying pipeline holds whichever one you pick.

Saved plans need the same care. Handle a saved plan as a secret, and do the same for any state or plan artifact that a CI job keeps.

One reason is how variables behave. A saved plan stores the value of each variable unless that variable is ephemeral. The provider takes secrets through write-only arguments, whose names end in `_wo`, such as those on vault credentials and on a deployment's GitHub repository. Every variable that feeds one of those arguments is declared like this:

```hcl
variable "repo_secret" {
  ephemeral = true
}
```

When you add a `_wo` argument in a pull request, confirm that its variable has `ephemeral = true` before anyone saves a plan. HashiCorp's Manage sensitive data guide covers the remaining practices.